**Q: When I group connector analytics by user, the managed-auth fields are filled in, but they turn null once I group by product for the same day. What could explain that?**

One possible cause is mint events. In the Claude API's Get Connector Usage endpoint (`GET /v1/organizations/analytics/connectors`, Claude Enterprise plan, `read:analytics` scope), a managed-token mint event is a managed credential being provisioned for a user's use of a connector. It carries user attribution but not surface attribution.

On `user_id` and `rbac_group_id` cuts, such as `group_by[]=user_id`, a mint event counts as observed auth activity, attributed to the user the credential was provisioned for. It never counts on a cut that references `product`, whether by group or by filter. If mint events were the only auth activity, a product cut has nothing observed and reports null.